**Archived tag keys allow removal only**

An archived tag key, in the Claude Admin API's beta project tags feature, accepts one kind of change: its value can be removed from a project. Two other operations are closed to it. A project can't be given a new value for that key, and values can't be added to the key's list through Add Project Tag Value (`POST /project_tag_keys/{project_tag_key_id}/values`).